**Which CARTO tools for Claude cover spatial analysis, maps and workflows? I need the exact names.**

CARTO's listing in the Claude marketplace names three spatial analysis tools: `calculate_isolines`, `calculate_od_matrix` and `geocode`. Maps are covered by two tools, `create_map` and `read_maps`. Workflows have three: `create_workflow`, `read_workflows` and `read_workflow_components`. These eight are part of a list of 24 tools in the listing, which also includes query, data and administration tools. The listing gives the tool names without parameters. It describes the CARTO MCP Server as letting Claude run spatial analyses, create and edit maps, and build and run analytical workflows.